A developer on a fitness tracking app plans to let Claude total up months of workout entries in a script that calls the app's lookup tool. While filling in an internal design note, she reaches a row asking how long the approach keeps data, and she has no answer yet.

The approach is programmatic tool calling on the Claude API, where Claude calls your tools from code that it writes. It is not eligible for zero data retention (ZDR). The reason is its foundation: the feature is built on code execution containers, the sandboxes in which Claude's code runs, and that data is retained for up to 30 days.

Her note can therefore record two things for the workout totals feature, which uses the code execution tool at `code_execution_20260120` or later: ZDR eligibility is "not eligible," and retention is up to 30 days.